A team lead opens her pull request and discovers two new commits and a reply to a reviewer, none of which she had read. She had run `/ship` in Claude Code earlier with auto mode on.

This is how a watch operates under those conditions. A watch is Claude's ongoing work on a pull request, beginning after `/ship`'s review or when someone types `/steward`. In auto mode, it can push commits or answer a reviewer before she sees them. The same holds where her rules or the sandbox allow a command, so auto mode isn't the only route to this result.

If she prefers to read such changes and replies beforehand, she can ask Claude to check with her first. Typing `/steward stop` ends the watch altogether.